**Q: Planning a fan-out in Claude Managed Agents: one subagent definition, 40 tasks. Since it's a single agent, does it take only one thread?**

No. The primary thread's agent may call many copies of the same subagent, and doing so creates multiple threads, all associated with that one `agent`. Those are child threads, and a session holds at most 25 child threads at a time, so 40 simultaneous copies won't fit.

Finishing a task doesn't release a slot either. A thread that has gone idle still counts toward the 25 until you archive it. For your plan, archive the completed threads so that later copies have room. The primary thread isn't counted, and advisor consultation threads and workflow run threads are exempt from the limit. Managed Agents is currently in beta.